Moving a Claude Managed Agents (beta) agent onto Claude Fable 5.2 or Claude Mythos 5.2 calls for a second change if the agent has an advisor. An advisor such as `claude-opus-5-6` is not accepted for those agent models. The `model` value inside the `advisor` member of the `multiagent` block has to become either `claude-fable-5-2` or `claude-mythos-5-2`.